The **Plugins** page in Cowork is where you browse, install, and upload plugins, the packages that extend what Claude can do. Reach it by opening **Customize** in the sidebar and then selecting **Plugins**. On that page, **Discover** shows the plugins that are available. Anthropic's official catalog is the default marketplace, and other marketplaces can be added by URL.